**Q: I had Claude send a few photos to a connected app, then deleted the chat. That removes them from the app too, right?**

No. Deleting your chat or session from Claude doesn't delete the file from the connected app. Once Claude sends a file using file transfers with connectors (in beta), the app handles it under its own terms and privacy policy, or under your organization's agreement with that app.

Photos and videos can carry more than the image itself. They may include other metadata, such as the location where they were taken, which is worth remembering before you ask Claude to send them.